**Q: I'm an engineer at a security firm that has no CVP approval yet. Can I apply right now to sell a Claude-based security service to our customers?**

Not yet. External use of Anthropic's Cyber Verification Program (CVP) means serving customers, and the account that applies must already be approved for CVP. You also need to be an Owner or Primary Owner of that Claude account, or an Admin of that Claude Console account.

Two kinds of offering accept applications. In a managed service, your staff use Claude and customers receive only staff-reviewed deliverables. A constrained product is a defensive security tool whose customers can't direct the model or see its raw output; it requires Defense Access and data retention. Applications for unconstrained products, such as ones where customers prompt the model, aren't available yet.